The output of `axt-verify`, Anthropic's checker for the beta Access Transparency transparency log, has four parts: your origin, the tree size and root hash of the checkpoint it verified, the tree size from which the append-only check started, and event counts by outcome. The outcomes are Verified, Pending, Not logged and Failed. Verified means that a leaf rebuilt from the served event is committed at the event's index in the signed log. Adding `--json` yields the same report as one JSON object on each line.